# Review thread: a documentation fix from an SDK maintainer

This illustrative exchange takes place on a pull request in the Model Context Protocol (MCP) project. The author is a Maintainer, someone who drives one component of MCP, in this case an SDK.

**Author:** I noticed an unclear paragraph in the general MCP documentation. It is outside my area, so should I be touching it at all?

**Reviewer:** Yes. Your formal responsibility as a Maintainer covers the documentation, issues and content suggestions for your own area. Even so, Maintainers and Core Maintainers are encouraged to improve any part of MCP, whatever their assignments say.

**Author:** Who owns this page, then?

**Reviewer:** A component with no dedicated maintainer, and documentation is an example, falls to the Core Maintainers, who steer the overall project. They and the Lead Maintainers are responsible for all aspects of MCP, which means everything under https://github.com/modelcontextprotocol.

**Author:** Could a Core Maintainer commit the fix directly and save a review?

**Reviewer:** They should not. Maintainers, Core Maintainers and Lead Maintainers should all contribute the way external contributors do instead of changing repositories directly. A pull request shows the intent behind a change and gives others room to discuss it.

**Author:** What happens next?

**Reviewer:** The standard contribution guidelines apply, and a maintainer handles the review. If your edit turns into a significant change, it gets escalated to Core Maintainer review.